**Our company is planning to offer Enterprise Frontier Safeguards to the businesses that use our product. A teammate says that changes Access Transparency for every Anthropic organization we have. Is he right?**

He's right that the rules differ, but wrong about how far that reaches. When you offer Enterprise Frontier Safeguards (EFS) to your customers, different Access Transparency rules apply only in the organization that carries those customers' traffic. They don't extend to your other organizations.

This holds on Claude Platform, on Claude Models on Google Cloud (Anthropic managed), and on Claude Platform on AWS. Access Transparency is the feature that records each time someone at Anthropic views your data, so check the rules for offering EFS to customers before assuming that the usual per-workspace triggers describe that one organization.